A card-game rules bot is due for a model upgrade from `claude-sonnet-5-5`, and its developer has candidates from several families. The bot relies on the SDK to resend refused questions to a backup model, so she wants to confirm that each candidate works with that behavior.

The behavior is client-side fallback, a beta feature of the Claude SDKs for the Messages API. Twelve models are listed as supported:

- Fable: `claude-fable-5-2`, `claude-fable-5-1`, `claude-fable-5`
- Mythos: `claude-mythos-5-2`, `claude-mythos-5-1`, `claude-mythos-5`
- Opus: `claude-opus-5-6`, `claude-opus-5-5`, `claude-opus-5`
- Sonnet: `claude-sonnet-5-6`, `claude-sonnet-5-5`
- Haiku: `claude-haiku-5-5`

Her current model appears there, and so do her candidates `claude-sonnet-5-6`, `claude-opus-5-6` and `claude-fable-5-2`. She can change the model named in the request to any of them and keep the middleware on the client.